**`-e API_TOKEN`: passing the setup token on Docker Compose**

`-e API_TOKEN` hands the setup token to the setup component of a Claude Enterprise MCP tunnel on Docker Compose. From the deployment directory, run this and paste the token at the prompt:

```bash
(
  printf 'Setup token: '; read -rs API_TOKEN; echo
  export API_TOKEN
  docker compose run --rm -T -e API_TOKEN setup </dev/null
)
```

The log ends with `init completed successfully`. Use the first host only. On an added host, setup can add a second certificate authority (CA) to the tunnel and replace that host's certificate. Research preview tunnels need release 3.0.0 or later.